# Practice quiz: volume names and retention settings in self-hosted Claude Managed Agents

A self-hosted Claude Managed Agents server can run on Docker Compose or on Kubernetes. Each stores a session's `/workspace` directory in a volume and can remove idle ones. Answer first, then compare.

**Questions**

1. An operator has a session ID but not the sandbox name. On which platform does the volume name contain the session ID?
2. Which naming pattern does the other platform use?
3. A Docker Compose operator never touched the idle limit. How long is it, and where would it be changed?
4. That operator unpauses an agent whose session volume is past the limit. When can the volume be deleted?
5. A Kubernetes cluster has `dispatcher.retentionDays` at `0` during a pause. Does the dispatcher record the pause?
6. What extra check applies to an older Kubernetes installation?

**Answers**

1. Docker Compose. The pattern there is `<project>-ws-<session-id>`.
2. Kubernetes uses `workspace-<sandbox-name>`, so the sandbox name is what the operator needs.
3. It is 7 days by default. The variable is `CMA_SANDBOX_WORKSPACE_KEEP`, and it belongs in `.env`.
4. At the first check that follows the unpause. Checks take place hourly or when the stack restarts.
5. No. The dispatcher performs its check every 5 minutes, but a pause gets recorded only while the value is above `0`.
6. Operators who aren't on the latest release should find out whether `dispatcher.retentionDays` can delete files during a pause.